Suppose a Python service is being set up to call Claude through Claude Platform on AWS. The Anthropic Python SDK supplies that integration as an optional pip extra, and the command is `pip install "anthropic[aws]"`. A second service that goes through Amazon Bedrock needs a different extra, installed with `pip install "anthropic[bedrock]"`. The name in brackets follows the service: Claude Platform on AWS maps to `aws`, and Amazon Bedrock maps to `bedrock`.